While reviewing monthly spend, a platform administrator named Yusuf sees fresh cache write charges at intervals during his team's long code-review agent runs. They line up with the moments when old file contents disappear from the conversation.

The team uses tool-result clearing in the Claude API, the `clear_tool_uses_20250919` edit under the beta `context-management-2025-06-27`. It replaces older tool results with placeholders, and doing so invalidates cached prompt prefixes. Each firing therefore incurs cache write costs. Subsequent requests can reuse the newly cached prefix.

Clearing itself has no inference cost, so the cache write is the trade-off to budget for. To make each invalidation worthwhile, the team should clear enough tokens per firing, which the `clear_at_least` parameter ensures. In Python:

```python
"clear_at_least": {"type": "input_tokens", "value": 10_000},
```